`event_delta`, together with the `event_start` that precedes it, lives only on the live stream of a Claude Managed Agents (beta) session. The start event announces the type and `id` of an upcoming event, and the deltas carry its incremental text. Neither one is ever persisted. A call to the session's event history returns none of them:

```
GET /v1/sessions/{session_id}/events
```

Each session thread's event history omits them as well. The buffered `agent.message` is the authoritative record of the agent's text.